**The condensing prompt in Clinical Trial Forecast**

Clinical Trial Forecast is a skill in Anthropic's GitHub repository anthropics/life-sciences. It estimates the probability that a registered clinical trial meets its goal and returns a cited report along with the simulation model behind the number. One of its prompt templates, `clinical-trial-forecast/prompts/condense_part.md`, asks Claude to shorten a single part of a report about a given indication and asset. The target is a hard word ceiling, and tables count toward it. A style guide is inserted at the very top of the template, and it prevails wherever another instruction in the prompt conflicts with it.

The condensing agent works without tools. It may not introduce facts, and any number, parameter name, citation or figure reference that it retains must stay unchanged.

Words are allocated by load. The template supplies a ranking of where the forecast's uncertainty sits, filled in through the `{{load_bearing}}` placeholder, and a step counts as load-bearing when its parameters are at the top of that ranking.

The first step of cutting names what has to survive untouched in substance:

- The headline numbers stay, together with their intervals.
- Every table and figure that grounds a load-bearing step stays.
- The "Anchored on / Model choice / Why not / Swing" bullets for those steps stay.
- The closing "What the model says" bullets stay, if the part has them.
- Every equation in an appendix stays.